Engagement totals, trends over time, top and bottom posts, and which platforms convert make up the Performance dimension of the social-media audit in the Antwork plugin for Claude. The `antwork-audit` skill invokes `antwork-performance` for it. A separate dimension, Cadence & Timing, looks at the scheduling backlog, how often posts go out, gaps and clustering, and whether the preferred posting times are met; its owner is the `antwork-cadence` agent.